A Claude response can end because the model's context window filled up, rather than because the request's own `max_tokens` limit was hit. The Messages API reports this with `stop_reason: "model_context_window_exceeded"`. Code that sees this value should regard the content as cut off, not complete. One condition changes the procedure: a request using the beta Resumable Messages feature follows the steps defined for that feature.